The developer of a newsroom archive tool is about to announce that editors can search old articles through Claude. Her proof is a log line from yesterday saying the link to Anthropic was accepted.

That proof is incomplete. In a Claude Enterprise MCP tunnel, `relay authenticated` in the tunnel client's log shows that Anthropic accepted the connect token. It doesn't prove a current connection, or a correct domain and certificate.

When the MCP server has a connector, test the tunnel with a tool call. A member of the organization connects to it in claude.ai and asks Claude to use one of its tools, and she then looks in the `mcp-proxy` log for a `request completed` line with status `200` or `202` at the time of the request. On a research preview tunnel, these steps require release 3.0.0 or later.